**How to set up Claude Code Action**

These steps install Claude Code Action (repository anthropics/claude-code-action) by the route its README calls the easiest.

**Step 1: Check eligibility.** Two conditions apply. You must be an admin of the repository in order to install the GitHub app and add secrets. You must also be a direct Anthropic API user, because the quickstart is available only to those users. On AWS Bedrock, Google Vertex AI or Microsoft Foundry, skip step 2 and follow docs/cloud-providers.md in the same repository.

**Step 2: Run the installer.** Start Claude Code in the terminal:

```
claude
```

Then run this command inside it:

```
/install-github-app
```

The command walks you through setting up the GitHub app and the required secrets.

**Step 3: Pick a pattern.** The Solutions Guide holds ready-to-use automations, each with complete working examples, configuration details and expected outcomes. For reviews, it has automatic PR code review, path-specific reviews that trigger on critical file changes, external contributor reviews, custom review checklists and security-focused reviews aligned with OWASP. It also covers scheduled maintenance, issue triage and labeling, documentation sync, and DIY progress tracking, which creates tracking comments in automation mode.

**If you already run v0.x:** the Migration Guide has step-by-step instructions for moving workflows to v1.0. According to the README, the new version makes configuration simpler and stays compatible with most existing setups.